Adding an Anthropic-reviewed tool to Claude Desktop conversations takes four steps:

1. Open Settings > Extensions.
2. Click "Browse extensions" to view the directory.
3. Click "Install" on the chosen tool.
4. Complete any configuration it requires, for example an API key.

The tool then becomes available in conversations automatically. What gets installed this way is a desktop extension, a single-click package containing a local Model Context Protocol (MCP) server.